Checking balances, looking into patterns that span every account, and reviewing categories, labels and saved searches are tasks that a PocketSmith user can hand to Claude. Transactions can likewise be searched, filtered and categorized through plain-language requests. PocketSmith lists these abilities, aimed at helping people understand their money, for the Claude marketplace connector named PocketSmith Complete Access.